**Two engineers talk through Claude's web fetch tool on Microsoft Foundry**

Priya had joined a team whose product compares hardware spec sheets, which Claude reads through the web fetch tool. That tool retrieves full webpages and PDFs.

"We run on Microsoft Foundry," she said. "Does web fetch work there?"

"Through the Messages API, yes, with every model," Tomas answered. "The next thing to ask is who hosts the deployment, because Foundry has two options: hosted on Azure and hosted on Anthropic."

"Ours is hosted on Azure."

"Then `web_fetch_20250910`, the basic version, is the only one we can declare. We get no dynamic filtering, no response inclusion and no cache bypass."

"What would dynamic filtering give us?"

"With Claude 4.6 and later models and Claude Mythos Preview, Claude can write and run code that discards irrelevant fetched content before it reaches the context window, which lowers token consumption. If we want that on Foundry, or either of the other two features, we need a deployment hosted on Anthropic. Those accept all versions of the tool."

Priya made a note. "I also read that Managed Agents has web fetch on by default once you add the agent toolset. Could we use it that way?"

"Not on the strength of Foundry's availability listing. Both Foundry hosting options list web fetch for the Messages API alone, and Managed Agents appears under neither. Three other platforms list both APIs, on all models: the Claude API, Claude Platform on AWS, and Claude Models on Google Cloud (Anthropic managed)."